**Seeing who uses which model across the company**

The head of IT at an engineering consultancy wants to know how accounts relate to one another and which models get used in different parts of the business. Right now he pieces this together from conversations with team leads, and the picture never quite adds up.

Wiz, a third-party security platform, integrates through the Claude Compliance API to map identity relationships and track model usage across the enterprise. The same connector discovers AI projects, models, and users.

Access to the Compliance API comes with Claude Enterprise plans and is also open to Claude Platform customers. His company uses Claude Enterprise, so the Primary Owner enables the API at Organization settings > API. With several linked organizations, the Primary Owner can click "+Create key" under Keys to make one key covering all of them; Owners can create keys only for their own organization.